Subscribing to video canvases in rapid succession can fail in a Windows app built on the Zoom Video SDK, so the troubleshooting guide in Claude's Zoom plugin places a pause between the calls:

```cpp
canvas->subscribeWithView(hwnd1, ...);
Sleep(200);  // Add delay
canvas->subscribeWithView(hwnd2, ...);
```

The `Sleep(200)` line separates one `subscribeWithView` call from the next. An app can recognise this failure by the callback it triggers: `onVideoCanvasSubscribeFail` fires with reason 6, which is named TooFrequentCall.